"For your security, sign in again to change this setting" is the message Claude shows because two-step verification by text message can be set up, changed, or turned off only shortly after signing in. The fix is to log out, sign in again, and go straight back to Settings > Account. One warning applies: when two-step verification is already on, signing back in requires a texted code. A user who can't receive texts at their number should not log out or click "Sign in again."